**`ANTHROPIC_COMPLIANCE_API_KEY` in the activities request**

`ANTHROPIC_COMPLIANCE_API_KEY` is the environment variable that holds the compliance API key in the example request to `GET /v1/compliance/activities`, the Claude Compliance API's activity listing endpoint. The shell expands the variable, and curl sends its value as a bearer token in the `Authorization` header:

```bash
curl https://api.anthropic.com/v1/compliance/activities \
    -H 'anthropic-version: 2026-10-21' \
    -H "Authorization: Bearer $ANTHROPIC_COMPLIANCE_API_KEY"
```